Public share links to chats stop working permanently when a personal Claude account migrates to a Team or Enterprise organization. The same is true of the public links of published legacy artifacts, the kind made in a chat, and publishing a legacy artifact isn't available on Team and Enterprise plans. Pending share invites don't move either. Before migrating, save a copy of anything published as an artifact and send publicly linked content to people another way.